**`read`, `write` and `web_fetch` as a support agent's whole built-in set**

`read`, `write` and `web_fetch` are enough built-in tools for a Claude Managed Agents (beta) agent that reads tickets. The first two handle its draft, and the third opens the help center. In Python, the `configs` list of `agent_toolset_20260401` is:

```python
"configs": [
    {"name": "read", "enabled": True,
     "permission_policy": {"type": "always_allow"}},
    {"name": "write", "enabled": True,
     "permission_policy": {"type": "auto"}},
    {"name": "web_fetch", "enabled": True,
     "allowed_domains": ["help.example.com"],
     "permission_policy": {"type": "auto"}},
]
```

Neither `write` nor `web_fetch` calls for `always_ask` here. A ticket that steers the agent toward them can only produce changed sandbox files or opened help center pages.